`release_notes` is an optional string field in the form-data body of Create Plugin Version (`POST /v1/organizations/plugins/{plugin_id}/versions`) in the Claude Plugins API. It holds up to 5,000 characters, is stored with the version and appears in the version history in claude.ai. The returned version object echoes it as supplied, or gives null when none were sent:

```json
"release_notes": "Adds a review checklist for database migrations."
```

The API is limited to Claude Enterprise organizations, excluding Claude Console and HIPAA-readiness organizations.